Curators at a museum use an assistant on the Claude API to arrange loans of artwork. It reads lenders' emails, opens shipping tickets, and fetches courier pages. After making the slow insurance quote an async tool, the developer reviewed only that tool for attacks.

The review is too narrow, because prompt injection can happen with any tool. Tickets, emails, build logs, and fetched pages carry text from outside the developer's control. An attacker who can influence that text might embed instructions that try to redirect Claude, which is called indirect prompt injection.

Async tools raise the odds of one version of the attack. An async tool's result can appear much later in the conversation than its call, so fake text has a better chance of passing as that result. The developer should treat the output of all the assistant's tools as untrusted.